Effort, as a Claude Code setting, governs how hard the model works on a task. It does not change what the model knows, because capability comes from the model that was chosen. Whichever model is running, effort acts as a dial for cost and token usage. It should match the complexity of the task, since setting it too low and setting it too high both add cost.